**We've defined our process improvement with Claude. Can it also produce the materials to put it in place, or is that on us?**

Claude can create them. Once the workflow improvement is defined in Claude.ai, ask for implementation materials in a follow-up prompt:

```
Based on the workflow improvement I've defined, create the specific materials I need to implement this: example prompts I'll use, any template files I should have, specific MCP connections to set up, and a step-by-step guide I can follow.
```

You receive example prompts you can start using right away, any template files that would help, instructions for connecting tools through MCP (the connections that let Claude access systems such as Google Drive), and a guide that walks you through setup.